Sizing a set of documents for one request starts with a word or character count. A 500k-word archive sits under the roughly 555k words that 1M tokens represents for Claude Opus 5, while a 700k-word archive goes over it. In characters, the yardstick is about 2.5M Unicode characters. The 700k-word archive would have fit under the older estimate of about 750k words, which applies only to models before Claude Opus 4.7 and the current tokenizer that it introduced.